**5-minute cache setting at 5% and 10% of turns paused**

The 5-minute prompt cache setting on the Claude API lost its price advantage once enough turns followed a long pause. Anthropic measured this on Claude Sonnet 5.5 with a 20-issue triage job. At 10% of turns paused, it averaged 54% above the 1-hour setting, ranging from 36% to 73% over three runs. At 5% paused the average gap was only 5%, from 2% less to 12% more, which falls inside run-to-run variation because that draw's pauses landed on small prefixes.